The tech-debt skill in Anthropic's Engineering plugin (repository anthropics/knowledge-work-plugins) lists its triggers in the `description` field at the top of its SKILL.md file. Four phrases are named there: "tech debt", "technical debt audit", "what should we refactor" and "code health". The same description also says the skill applies when the user asks about code quality, refactoring priorities or a maintenance backlog.